**I'm tired of re-explaining my setup every time I open a new chat with Claude. Does it remember anything between conversations?**

It does, through the memory feature in the Claude apps. As Anthropic described it on November 20, 2025, memory lets Claude keep track of your preferences, your projects and your working style, so context carries forward from one conversation to the next. Anthropic gave two examples: tell Claude you prefer prose over bullet points, or that you're planning a Q1 launch, and it will remember. The aim Anthropic stated was that a good thinking partner shouldn't make you start from scratch each time.